`forecast-sales` is a skill in the Sales Pipeline for GoHighLevel plugin from MakeBox. It estimates which GoHighLevel deals may close in a period and for how much. The estimate is built from the values, dates and chances recorded in the CRM (customer relationship management system), and the skill compares it with what was won. It is meant for requests for a sales forecast.